**Check prompts and tool calls**, **Validate tool calls**, **Check files** and **Send file content** are the four switches that choose what Inference hooks send to your AI security server. Inference hooks are the Claude Enterprise feature that holds what you check for an allow or deny verdict from that server. The first two switches are on by default. **Check files**, which is in beta, and **Send file content** are off by default. All four sit beneath the main control, **Enforce verdicts**: while it is off, none of them sends anything.